Should a ticket router stream Claude's reply? Anthropic's Python deployment example for ticket routing on the Claude API does not. Its parsing step works on the whole response at once, searching the complete text for the `<summary>` tags and the `<intent>` tags that hold the two results. The call to `client.messages.create` therefore turns streaming off explicitly with this argument:

```python
stream=False
```